**Ordering the tickets for a key-to-federation cutover**

*I manage the sprint, not the code. The team has tickets for "delete key", "set up federation" and "unset env var". What sequence keeps our Claude API integration online?*

Workload Identity Federation replaces the static key with short-lived tokens, and the no-downtime order is:

1. Configure federation in parallel and confirm that the federation rule matches the workload's token. `ANTHROPIC_API_KEY` stays in place during this step.
2. Run `ant auth status` inside the workload. The key still wins.
3. Unset `ANTHROPIC_API_KEY` everywhere it is injected, then rerun the command to confirm that federation wins.
4. Delete the key on the Claude Console's API keys page (`platform.claude.com/keys/api-keys`).

The deletion ticket goes last and waits until the workload is running on the federated token.